**Design note: what the input documents can and cannot answer**

The question posed in the Claude Cookbook recipe "Using Haiku as a sub-agent" (published March 13, 2024) has two halves: how Apple's net sales changed from quarter to quarter in the 2023 financial year, and what the key contributors to those changes were. The extraction stage assigns one earnings PDF, rendered as page images, to each Claude Haiku 5.5 call, or sub-agent. Each sub-agent returns a Markdown report with numbered sections.

The first half is well served. The sections Total Net Sales for the Quarter, Net Sales by Category and Net Sales by Reportable Segment are filled with figures from the statements.

For the second half, the chosen PDFs are a limitation. They omit Management's Discussion and Analysis (MD&A), segment commentary and management's narrative account of the drivers. In the Q4 FY23 sample, Claude Haiku 5.5 put "Not reported in this document" under Key Contributors to Changes in Net Sales. It explained that it had been given only the condensed consolidated Statement of Operations, Balance Sheet and Cash Flows, and it said that the Form 10-K's MD&A section or the earnings press release would need review.

A smaller case appears in the Document Identification section of the Q3 FY2023 sample. Claude Haiku 5.5 reported the document type, the fiscal quarter, the scope and the period-end date of July 1, 2023. For the filing or release date it supplied no value and wrote "Not explicitly stated in the provided document excerpt".

A pipeline built on this pattern that needs management's stated reasons has to include documents containing them among its inputs.